The owner of a bike-repair shop wants to know whether a rewritten prompt improved the shop's Claude chatbot. The developer has a folder of JSON results and is halfway through writing a small web page to display them.

That page is unnecessary. In the claude-api skill's eval workflow (`/claude-api build-eval`), the thing handed over after a run is the generated `report.html`. Raw JSON is never the deliverable, and neither is hand-written HTML. A builder script in the skill's own directory produces the report: the full `build-report.mjs` if it is present there, otherwise `build-report-lite.mjs`, which always ships with the skill. Run it with `node` or `bun` against the flow directory that holds the results:

```bash
R="<base directory>/shared/evals/report"
B="$R/build-report.mjs"; [ -f "$B" ] || B="$R/build-report-lite.mjs"
node "$B" .claude/hillclimb/<flow>/
```

The shop owner then gets the path to `report.html`.